A number theory hobbyist has a proof that looks surprisingly strong, with one small step marked as still to be filled in. He wants quick tests for whether the argument is hollow.

Two checks in the math-olympiad skill (`anthropics/claude-plugins-official`) apply here. They are verifier patterns, numbered attacks that a fresh verifier agent runs on a proof.

Pattern #4 asks whether the theorem specializes to a famous object, such as ζ or quadratic reciprocity, and proves something open about it. If it does, the skill concludes that the proof has a gap.

Pattern #18 deals with the unfinished step. The verifier substitutes the proof's own intermediate identities into any "remaining gap". If that substitution recovers the original claim, the argument is tautological: what remains to be proved is the problem itself.